**Why an `ANTHROPIC_OPEN_TELEMETRY*` variable can be ignored**

Suppose `ANTHROPIC_OPEN_TELEMETRY_TRACES_CONTENT_MODE=content` is set, yet a Python Anthropic SDK client stays in the default `metadata_only` mode:

```python
# provider is an OpenTelemetry TracerProvider
client = Anthropic(open_telemetry={"tracer_provider": provider})
```

Values from code are not merged with values from the environment. Supplying the OpenTelemetry option to the client replaces its environment variables wholesale, down to nested keys, and anything left unspecified falls back to its default. The option responsible is `open_telemetry`, spelled `openTelemetry` for TypeScript, Java and PHP, `OpenTelemetry` for C#, `option.With…()` for Go and `.open_telemetry()` for Rust.